Every job at a textile mill's IT department runs on machines built from the same configuration and feeding the same log collector. The sysadmin adding a loom-maintenance agent wants its commands to appear in those logs like any other process.

A self-hosted sandbox in Claude Managed Agents (beta) fits. A worker, the program that executes the agent's bash and file tool calls, runs on hosts that the mill configures, logs, and audits. This is how tools come under an organization's own compliance and audit controls.

Those controls extend to the hosts and stop there. Choosing a self-hosted sandbox or a cloud environment leaves the compliance coverage of Managed Agents as it is, and the service keeps conversation history for the same length of time under either option.